**Is 3.27.0 an exact pin or a floor for `anthropic-java` tracing?**

*Gradle project, SDK already declared, and no OpenTelemetry anywhere yet.*

Treat it as a floor. When your build file already declares `com.anthropic:anthropic-java`, update the Anthropic Java SDK to at least version 3.27.0 for OpenTelemetry tracing. A later version also meets the requirement. In Gradle, the minimum looks like this:

```kotlin
implementation("com.anthropic:anthropic-java:3.27.0")
```

Because your Java application doesn't use the OpenTelemetry SDK yet, add two more dependencies so that spans (records of traced operations) can be printed to the console: `io.opentelemetry:opentelemetry-sdk` and `io.opentelemetry:opentelemetry-exporter-logging`. Take both at the latest version on Maven Central.